**Hey, I'm confused. A control in our Compliance API security posture output says `failed_check_accepted_risk`. Did it fail, or was it accepted?**

Both things are true at once. That `status`, returned by `GET /v1/compliance/organizations/{organization_id}/security_posture`, tells you the automatic check on the control fails and that an accepted risk is in effect for it.

For scoring, look at `rating`, the control's overall result. The `passed` rating includes controls with an accepted risk in effect, whether they are automatic or manual. Don't mix this status up with `attested_accepted_risk`, which is the one for a manual control (one that only a person can check) attested as Accepted risk with the attestation in effect.